Claude's text editor tool never touches the file system by itself. When it is used through the Claude API, Claude only issues requests for file operations, such as creating a file, reading a directory or replacing text. The developer's application must contain functions that receive those requests and perform them. Without that handling code, Claude can ask for an edit but no file changes.